# Choosing a Windows UI Framework for the Zoom Video SDK

One fact about the Zoom Video SDK for Windows shapes the choice of interface framework: the SDK, videosdk.dll, is native C++. The "UI Integration Guide for Zoom Video SDK Windows" covers three options, Win32, WinForms and WPF. It belongs to the video-sdk skill of the partner-built Zoom plugin in the anthropics/knowledge-work-plugins repository. Three questions sort the options.

**Which language is the app written in?** A C++ app on Win32 shares the SDK's language and calls it directly, so no wrapper is needed. WinForms and WPF apps are C# .NET, and both require a C++/CLI wrapper, the bridge that connects C# code to the native SDK.

**Who should draw the video?** Win32 apps use the Canvas API, where rendering is the SDK's job. In WinForms the app takes video through the Raw Data Pipe and renders it itself. WPF uses the Raw Data Pipe too and adds a `BitmapSource` conversion.

**How do performance and complexity weigh?** By the guide's ratings, Win32 has Best performance at Medium complexity. WinForms has Good performance, also at Medium complexity. WPF has Good performance with extra conversion, and its complexity is rated Higher.

The answers combine as follows:

- A team that wants the top performance rating and can work in C++ matches Win32, which involves no wrapper.
- A C# team that wants to stay at Medium complexity matches WinForms, and takes on the C++/CLI wrapper and its own rendering.
- A team committed to WPF should plan for the wrapper, the Raw Data Pipe and the `BitmapSource` conversion, and expect the highest complexity rating of the three.